A high school chemistry teacher named Tomás wants Claude to remember his standards for lab handouts and classroom slides so that he stops retyping them. A colleague told him that Claude can save a set of instructions for reuse, and he wants to know what to set up before trying.

The feature is Claude Skills, which package a process once for use in any conversation. It has one prerequisite: code execution and file creation must be turned on. Tomás opens Settings > Capabilities > Skills and makes sure that code execution and file creation is on, which gives Claude the ability both to create Skills and to use them. After that, he can describe his handout standards in a chat and ask Claude to build the Skill.